**Q: I thought every step of a procedure had to live in `SKILL.md`, the main file of my Agent Skill. Can a long workflow sit somewhere else?**

It can. When workflows get large or complicated, with many steps, consider pushing them into separate files. `SKILL.md` then tells Claude which file to read based on the task it's currently doing. Claude reads additional files only as needed, so a branch that doesn't apply stays out of the context window. Link each workflow file directly from `SKILL.md`, one level deep, since Claude might only partially read files reached through nested references. The file names below are placeholders of your own choosing.

```markdown
**Creating a document?** Read [create.md](create.md)
**Editing a document?** Read [edit.md](edit.md)
```